**I reloaded plugins in Claude Code and got a warning about re-reading the whole conversation. What's going on, and is my plugin active?**

It isn't active yet. The message you saw reads:

```text
This reload changes MCP tools (...) — your next message will re-read the whole conversation instead of using the cache. Run /reload-plugins --force to apply.
```

Claude Code prints it when the reload would add or remove a plugin's MCP server, or the `LSP` tool, because that change invalidates your prompt cache. For the LSP case, the line starts with `This reload adds the LSP tool` or `This reload removes the LSP tool`.

You have two options. Run `/reload-plugins --force` to activate the plugin anyway, accepting that your next message re-reads the conversation without the cache, or start a new session.